To find out how many tokens an organization's API traffic has consumed and how much money it has spent, a person with the Developer, Billing, or Admin role opens two reports in the Claude Console. Token consumption appears at platform.claude.com/usage, which is the Usage page, and spending appears at platform.claude.com/cost, which is the Cost page. Together they make up the Console's cost and usage reporting.